**Q: Our Windows 10 machines have Claude Desktop on third-party (3P) from the MSIX installer, and some have no `%LOCALAPPDATA%\Claude-3p\`. Where's the data?**

On Windows versions before Windows 11 (build 22000), the application-data directory can be inside the package folder:

```
%LOCALAPPDATA%\Packages\Claude_pzs8sxrjxfjjc\LocalCache\Local\Claude-3p\
```

Claude Desktop 7.37095.0 or later creates the directory at `%LOCALAPPDATA%\Claude-3p\` instead, on Windows 10 version 21H2 or later and on Windows Server 2022, for a user who has no data yet. There are two exceptions: the Microsoft Store package, and devices where endpoint security software blocks the program that creates the directory. Data that is already in the `Packages` folder stays there, so check both locations.